# Troubleshooting Authentication and Permission Errors in the Claude Code GitHub Action

Three different failures in `anthropics/claude-code-action` can look alike. Match the symptom first, then apply the fix.

## Symptom: OIDC authentication errors

Under the default GitHub App authentication, the Claude GitHub app requires the workflow's OIDC token in order to function. The `id-token: write` permission must therefore be added to the workflow:

```yaml
permissions:
  contents: read
  id-token: write # Required for OIDC authentication
```

## Symptom: "403 Resource not accessible by integration"

This message appears when the action tries to fetch the authenticated user's information with a GitHub App installation token. Tokens of that kind have limited access and cannot reach the `/user` endpoint. The error typically affects only agent/automation mode workflows. Interactive workflows, the ones driven by @claude mentions, use the comment author's information and don't run into it.

The remedy is a pair of inputs, `bot_id` and `bot_name`, which default to Claude's bot credentials and remove the need to fetch user information from the API. If you use the default claude[bot], leave both unset. A custom bot needs both values:

```yaml
- uses: anthropics/claude-code-action@v1
  with:
    anthropic_api_key: ${{ secrets.ANTHROPIC_API_KEY }}
    bot_id: "12345678" # Your bot's GitHub user ID
    bot_name: "my-bot" # Your bot's username
```

## Symptom: Claude says you don't have permission to trigger it

Here the cause is the commenter's repository access. Triggering is limited to users with write permissions, as a security measure against unauthorized use. Confirm that the person who wrote the comment holds write access or higher.